**Where edits to an already-sent Claude conversation come from**

History changes often originate outside the request builder. Compaction or truncation rewrites it, reminders and context get injected, and media handling alters content. Resuming a conversation re-reads it from a store and re-renders it. A process restart or deploy, a plugin or MCP connection, sub-agent transcripts and model switching can also touch `system`, `tools` or `messages`. Each of these paths, along with the request builder itself, can break preserved thinking, the Claude API requirement on models like Claude Fable 5.1 and Claude Opus 5.5 that replayed `thinking` blocks match their conversation.